**After swapping `AnthropicBedrock` for the Claude Platform on AWS client, our nightly job dies at startup with the same environment as before. What changed?**

Check the region first. `AnthropicBedrock` falls back to `us-east-1` when none is given, so your job may have run all along without naming one. A Claude Platform on AWS client has no such fallback, and a missing region throws at construction, before any request is sent. Set it explicitly, either as a constructor argument or through `AWS_REGION`:

```bash
export AWS_REGION=us-east-1
```

Use whichever region your deployment targets. The workspace ID is required too and also has no default, so confirm that `ANTHROPIC_AWS_WORKSPACE_ID` or the matching constructor argument is present while you're editing the job.